An engineer at a hotel booking company has just connected an internal reservations MCP server to Claude. Her cleanup checklist has a line reading "revoke the temporary credentials used during install", and she can't work out what to revoke.

She can strike that line. She deployed MCP tunnels on Claude Platform (research preview) with Docker Compose and programmatic access. In that flow the setup component, run with `docker compose run --rm setup`, authenticates through Workload Identity Federation to fetch the tunnel token, generate a CA and server certificate, and register the CA with Anthropic. Workload Identity Federation tokens are short-lived, lasting 1 hour by default, and expire automatically. Once setup completes, none of them needs revoking.

The tunnel token is a separate credential: it is stored in `data/tunnel-token` and passed to the cloudflared container as `TUNNEL_TOKEN`.